Halfway through a five-minute traffic test, Amara's MCP server crashes. She expects the remaining minutes to fill her results with thousands of instant failures, but the test ends early.

The MCP Inspector guards against exactly this in a load run. It stops early once 50 calls in a row have thrown, or once calls have done nothing but throw for a full second. Only thrown calls count toward that limit. A tool error does not, because it is the server answering, so a live server that keeps returning error results will not trigger this stop.

The summary covers what completed, a warning goes to stderr, and the summary carries:

```json
"stoppedEarly": { "reason": "consecutive_errors" }
```

The exit code is unchanged by this stop. If Amara wants a script to notice the crash, it can check the summary for that field.